What if a correctly signed webhook of some other type reaches an endpoint meant to start self-hosted workers for Claude Managed Agents (beta)? The example Python handler treats it as a success that requires nothing: it responds 200 with `{"status": "ignored"}` and leaves the work queue alone. Only `session.status_run_started` gets past this filter and starts work. The handler learns the type from the verified event, in the field `event.data.type`:

```python
if event.data.type != "session.status_run_started":
    return {"status": "ignored"}, 200
```